Claude Sonnet 5.6 pairs speed with intelligence and is built for coding, agent, and enterprise workloads that are well scoped. Its comparative latency, a rating relative to the rest of the current Claude lineup, is Fast. Typical tasks for it include agentic tool use, visual understanding, data analysis, content creation, targeted code generation, and bug fixes. The Fast label is not a fixed response time: actual latency varies with the length of the prompt, the length of the output, and the thinking effort.